`/mnt/memory` must be writable on any host where a self-hosted Claude Managed Agents sandbox uses memory stores, which Anthropic stores and copies into the sandbox for the session. The host also has to be POSIX, meaning Linux or macOS. Windows is excluded because the worker opens memory files with `O_NOFOLLOW`. These two conditions come on top of the worker's ordinary runtime dependencies, such as `/bin/bash` for the SDK helpers.